`plugin_id` and `served_version_id` are the two inputs of the Update Plugin endpoint in the Plugins API for Claude Enterprise organizations. `plugin_id` is a path parameter in `POST /v1/organizations/plugins/{plugin_id}` and holds the ID of the Plugin, prefixed `plugin_`. `served_version_id` is a string in the request body, prefixed `pluginver_`, and names the version to serve to members and to pin. The value `latest` is not accepted there. The pin that results cannot currently be undone.

```json
{
  "served_version_id": "pluginver_01KaZmQpRsTuVwXyZ2b4c6d8"
}
```